`claude plugin disable [plugin] [options]` is the Claude Code shell command that switches a plugin off while leaving it installed. It is run from a shell or script, outside a session:

```bash
claude plugin disable formatter
```

On success Claude Code prints `Successfully disabled plugin: formatter (scope: project)`, where the scope is the settings file that was written. A terminal shows this line without the word `Successfully`, which appears only when stdout or stderr isn't a terminal.